A travel planner app shows each customer the itinerary an agent produced for their trip. During testing, the results screen fills with unrelated files: sample spreadsheets, old uploads, material from other experiments. The app is calling the Files API List operation with no filter, and in that form List returns all files uploaded to the account.

The fix is the `scope_id` filter. With it, List returns only the files that one Managed Agents session wrote to `/mnt/session/outputs/`. The TypeScript SDK call includes the `managed-agents-2026-04-01` beta:

```ts
const itineraryFiles = await client.beta.files.list({
  scope_id,
  betas: ["managed-agents-2026-04-01"],
});
```

Over HTTP the filtered request is `GET /v1/files?scope_id=...`. The planner supplies the `scope_id` for the session that handled the customer's trip. An unfiltered list still suits an account-wide view of uploads, such as an internal admin page.